# Worked Example: A Poll Inside a Zoom Meeting

Polls are among the apps covered by "In-Meeting Apps", a use-case guide in the Zoom plugin at `partner-built/zoom-plugin` in Anthropic's knowledge-work-plugins repository. The guide deals with Zoom Apps that participants use inside the Zoom client during a meeting, and it includes a sample poll.

**Setup.** The poll passes four capabilities to `zoomSdk.config()`: `shareApp`, `getMeetingContext`, `getMeetingParticipants` and `sendAppInvitation`. Its state is an object named `currentPoll` with a `question`, a list of `options` and a `votes` object.

**Inviting people.**

```javascript
await zoomSdk.sendAppInvitation({
  action: 'open',
  message: 'Join the poll!'
});
```

**Voting.** Each vote is stored under the voter's `participantId`, which comes from the meeting context. The sample broadcasts the poll state after a vote is recorded, as it also does after a poll is created.

```javascript
async function submitVote(optionIndex) {
  const context = await zoomSdk.getMeetingContext();
  currentPoll.votes[context.participantId] = optionIndex;
  broadcastPollState();
}
```

**Counting.** For every option, the sample works out a count and a percentage of total votes:

```javascript
function getResults() {
  const counts = currentPoll.options.map((_, i) => 
    Object.values(currentPoll.votes).filter(v => v === i).length
  );
  return currentPoll.options.map((opt, i) => ({
    option: opt,
    count: counts[i],
    percentage: (counts[i] / Object.keys(currentPoll.votes).length * 100).toFixed(1)
  }));
}
```

Suppose a poll has two options and four participants vote, three for index 0 and one for index 1. The counts are 3 and 1, the total is 4, and the percentages come out as 75.0 and 25.0.